Working in PHP, the developer of a community-choir membership site wants to strip its rehearsal-reminder assistant back to basics, removing the instructions, the description and all tools. She has seen Python examples that pass `None` and needs the equivalent for her language.

In Claude Managed Agents (beta), clearing a field on an agent update means sending `null`. The PHP SDK sends those nulls as extra body parameters inside `requestOptions`. This argument on the update call clears the system prompt and the description:

```php
requestOptions: ['extraBodyParams' => ['system' => null, 'description' => null]]
```

This one clears the agent's tools:

```php
requestOptions: ['extraBodyParams' => ['tools' => null]]
```

Leaving those fields out of the update wouldn't remove them, since omitted fields keep their stored values. The agent's `name` and `model` can't be cleared this way or any other, because every agent needs both.